# Worked example: a renewal refused before the end date

Priya can attest on the Security posture page in claude.ai. One attestation, a value saved earlier on a control, has an end date approaching, and she wants to renew it. Nothing unusual shows on the attestation. After she clicks **Attest** in the dialog box, she reads: "This control's attestation has a comment that this page no longer shows for your organization".

**What the message means.** Data-handling settings prevent some organizations from saving comments. A comment written before such settings applied remains stored with its attestation, and the page hides it. Priya cannot look it up elsewhere, because nobody in her organization can read it on the page, in the report downloaded from the page, or through the Compliance API.

**Options she rejects.**

* Reloading does not end this refusal.
* Passing the task to an Owner is no fix, since the refusal can apply to every member who can attest.
* Retrying is hazardous. The page does not refuse in all cases, and a save that goes through can delete the comment without displaying it first.
* Clearing would permanently delete the comment she cannot see and end an attestation that is still in effect. The page might also not offer a way to attest on this control afterward.

**What she does.** Priya contacts her Anthropic account team and leaves the attestation alone.

**If the end date comes first.** Her refused renewal did not move the date, so the attestation ends when the date arrives. Anthropic continues to store both the attestation and its comment. The refusal outlasts the end date, so waiting for that date does not resolve it.